Which model should get a second try at a request that Claude Opus 5.6 refused? Pick one of three, since only these are permitted as fallbacks: `claude-opus-4-8`, `claude-opus-5`, or `claude-opus-5-5`. A team that writes its own retry logic, or relies on the SDK middleware, is doing client-side fallback, and the beta fallback credit covers those permitted models. A team on a supported platform that prefers the retry to happen on the server uses the other approach, a beta feature called server-side fallback.